**Staff on Claude Enterprise say chat stopped working about an hour after our key service went down. Are those connected?**

Very likely, if your organization uses a customer-managed encryption key (CMEK). An outage of your key management service (KMS) can stop Anthropic from reaching the key. When that happens, requests that store data under the key might still succeed for up to 1 hour. After that, they fail until Anthropic can reach the key again.

On Claude Enterprise, those requests include messages in chat and in voice mode, which matches what your staff are seeing, and the delay fits the 1-hour window. That hour is an upper limit rather than a guarantee, so failures can start sooner. Requests stop failing for this reason once the key is reachable.